A clerk for a volunteer board wants automatic minutes from Zoom meetings, with each remark credited to its speaker and only settled wording kept. The developer helping her needs to know the shape of the incoming text.

Zoom RTMS delivers both transcript and chat data as JSON text with content type 5, named MEDIA_CONTENT_TYPE_TEXT. The media-types reference in the Zoom plugin for Claude shows the structure of a transcript message:

```json
{
  "user_id": "user_id",
  "user_name": "Speaker Name",
  "text": "Transcribed text content",
  "timestamp": 1234567890,
  "is_final": true
}
```

The `user_id` and `user_name` fields identify the speaker, `text` holds the transcribed speech, and `timestamp` accompanies each message. The `is_final` field is true for finalized segments, so the minutes tool keeps the messages where it is true. If the board also wants typed messages, chat uses the same format and the same content type 5.